A sales operations analyst at a medical supplies firm maintains the customer records that reps visit. Before the team connects its field sales platform to Claude, he wants to see which tools deal with those records, including any that change or remove them.

In the Claude marketplace, Badger Maps (Standard) lists ten account tools among its 21 tools:

- `create_account`
- `delete_account`
- `get_account`
- `get_account_brief`
- `get_account_by_external_id`
- `get_accounts_in_area`
- `list_accounts`
- `search_accounts`
- `update_account`
- `update_account_address`

Six of the ten names begin with get, list or search. The other four begin with create, update or delete: `create_account`, `update_account`, `update_account_address` and `delete_account`. The last of these is the only tool in the whole Badger Maps (Standard) list whose name starts with delete, which is the detail the analyst was looking for.